A team that already ships a standard set of Claude Code plugins as a bundle such as `backend-standard` adds one more plugin by releasing a new version of the bundle with that plugin among its dependencies. Users can receive both the new version and the added plugin without running an update command, though installing the added dependency this way needs Claude Code v2.1.319 or later. If their marketplace doesn't do this by default, the setting to turn on is auto-update for that marketplace.